An online tutoring service receives a mix of student questions, from quick definitions to multi-step algebra problems. Its developer wrote a keyword filter that guesses which questions are hard and appends "reason carefully first" to those prompts. The filter often guesses wrong.

Claude Haiku 5.5 (`claude-haiku-5-5`) makes that judgment itself through adaptive thinking, a mode in which the model determines when to think and how much. On Claude Haiku 5.5, adaptive thinking is on by default, so the developer does not need to switch it on. It differs from extended thinking, the manual `budget_tokens` mode on earlier models.

He can try removing the filter and sending questions as they arrive. If he wants deeper or lighter thinking, he steers it with the `effort` parameter, which defaults to `medium` for Claude Haiku 5.5 on the Claude API.